**Q: I'm sure `outputStyle` goes directly in the `query()` options in the TypeScript Agent SDK. Am I misremembering?**

Yes. `outputStyle` is not a field of the `Options` object. To activate an output style, set `outputStyle` in the inline `settings` object or in a settings file. The inline form nests the key one level down, inside the `settings` option:

```typescript
import { query } from "@anthropic-ai/claude-agent-sdk";

for await (const message of query({
  prompt: "Hello",
  options: { settings: { outputStyle: "your-style-name" } },
})) {
  console.log(message);
}
```

Replace `your-style-name` with the style you want. The `settings` option is flexible: it accepts an inline settings object, a settings file path, or an inline JSON string. If you prefer the file route, put `outputStyle` in that file instead of in code.